**Why doesn't the TRES commit skill stick around until data collection is done?**

That is a deliberate choice in version 1 of `tres-data-collection-commit`, a skill in the TRES Finance plugin hosted in anthropics/claude-plugins-community. A commit is the run that pulls on-chain data into Tres Finance, and v1 intentionally exits right after triggering it instead of waiting for completion. The skill gives two linked reasons. Full-data commits, which collect transaction history as well as balances, can take a long time. Polling synchronously inside a chat is, in the skill's words, "painful at the long end." An optional wait is described only as a future enhancement that v1 does not implement.